When Claude for Government members need to carry their Claude Desktop data over to a different computer, an administrator has to allow it first, because the ability starts switched off. The data travels as an unencrypted zip file, and the feature works only in Claude Desktop 6.6395.0 or later. In the admin portal, go to **Settings > Config > Product availability**, expand the entry, turn its switch on, and finish with **Save changes**. The entry to look for is named **Export and import between computers**.